Two numbers for the same Claude API saving can conflict: one quoted in the claude-api skill's cost guide, another freshly fetched from Anthropic. For measured figures, the fetched value takes precedence. The reason is that per-model figures for Claude shift with every model release, which can leave a quoted number out of date. The places to check before estimating the size of a saving are Anthropic's Pricing and Cost Optimization pages.